**When thinking and Claude 3.7 reached the Python SDK**

Support for thinking arrived in the Anthropic Python SDK together with the Claude 3.7 model on 2025-02-24. The same update changed the client in two ways: the set of status exceptions grew, and the body of a request could be given as `NotGiven`. The release that carried all of these changes was version 0.47.0.